The location of a plugin marketplace decides which Claude Plugins API call should test it before synchronization into claude.ai. When the marketplace sits in a public GitHub repository, the right choice is Validate Plugin Marketplace Repository. When it is at hand as a `.zip` of the marketplace directory, that file goes to Validate Plugin Marketplace Archive. The Plugins API serves Claude Enterprise organizations only, apart from any with HIPAA readiness turned on.